**I mounted a file in my Claude Managed Agents session with `mount_path` set to `/data.csv`, and my prompt points the agent at `/data.csv`. Why isn't the file there?**

The path you give is rooted under the session's uploads directory, not at the top of the sandbox filesystem. Take this file resource, written in Python:

```python
{"type": "file", "file_id": file.id, "mount_path": "/data.csv"}
```

The agent reads that file at `/mnt/session/uploads/data.csv`. Change your prompt to refer to this full location. The `mount_path` value itself is fine as written, since paths should be absolute and begin with `/`; Claude Managed Agents (beta) places them beneath `/mnt/session/uploads`. In Java and PHP the field is `mountPath`, and in C# and Go it is `MountPath`.